# Worked example: a customer's Google Cloud Storage bucket via the Admin API

A company on Claude Platform uses Enterprise Frontier Safeguards (EFS), and its customer, Example Co, wants to hold its own Google Cloud Storage bucket. The company's admin chooses the Admin API route.

First, the admin calls `POST /v1/organizations/external_storage` with `user_profile_id` set to Example Co's user profile ID. The request has the same form as an Amazon S3 registration, except that `provider_config` is the `gcp` version in place of the `aws` one.

Although registration happened over the API, the setup materials come from the Claude Console. The admin gets the Terraform file and the two `terraform` commands there. Those commands carry Example Co's user profile ID. All of it goes to Example Co together with the Cloud Storage setup steps.

The admin's cover note makes two points. Example Co carries out only the Google Cloud steps, using the supplied file and commands. The remaining steps belong to the admin's company, and if something fails, Example Co reports it to that company. The note also explains that Example Co's folders sit under `<organization ID>/<user profile ID>/`, even though other EFS material shows `<organization ID>/`. The longer prefix applies to the access Example Co grants its reviewers, to `safeguards-data/slab/`, and to `review-responses/`, the folder where Anthropic reads Example Co's responses to Safety Cases.

Example Co confirms at 2:00 p.m. that it ran the setup. The admin holds off until 2:10 p.m., since the grants need 10 minutes to take effect, and then activates the bucket through the Admin API exactly as for the company's own bucket.